# Counting exercise: how many child threads does this Managed Agents session hold?

A session in Claude Managed Agents (multiagent orchestration, beta) may have at most 25 child threads at a time. This exercise applies the counting rules to a snapshot of one session.

**The snapshot**

- 9 subagent threads are working. A subagent is an agent to which the session's agent has delegated a task.
- 12 subagent threads have reported and sit idle. Nobody has archived them.
- One workflow run, a background program that the agent wrote to run many agents, has threads of its own.
- The primary thread consulted its advisor, a model that gives it guidance mid-turn, during planning.

**Step 1: working subagent threads.** All 9 count.

**Step 2: idle subagent threads.** All 12 count, because the limit includes idle threads. They remain because a subagent's thread stays available until you archive it, which is what lets the agent send it a follow-up message.

**Step 3: the workflow run's threads.** These add nothing to the total. They also need no cleanup from you: the server archives each by the end of its run. The agent cannot send them follow-ups.

**Step 4: advisor threads.** These are excluded as well. The advisor is outside the thread limit but is still billed, at the advisor model's rates. Just the primary thread can consult it, so none of the subagents can. Advisor models are not offered on Amazon Bedrock.

**Total:** 9 + 12 = 21 of 25, leaving room for 4 more child threads.

The subagents form a single layer, since delegation goes one level deep, and each of their session threads can be listed and streamed.